**Making Claude's coordinates match the developer's image**

For a crop request to land on the intended region, Claude and the application must share one pixel space. The Claude Cookbook zoom-tool pattern achieves this in three ways. The tool's inputs are absolute pixels. The prompt gives each image's width and height and includes the sentence "Coordinates are absolute pixels with the origin at the top-left corner." The image itself is resized ahead of time, so that the copy the developer keeps corresponds 1:1 to what Claude sees; the function used for that step is `resized_size()`.